**How review findings feed CLAUDE.md and REVIEW.md**

CLAUDE.md, part of the configuration that steers Claude, receives corrections from pull request (PR) review in Anthropic's AI-native SDLC playbook. When a review flags a mistake for the second time, the correction goes into CLAUDE.md as part of that review. Because review reads CLAUDE.md, the mistake is caught from the next PR onwards. Review also flags changes that make CLAUDE.md outdated. Once a month the tech lead tunes the setup by rating findings and capping Nit volume in REVIEW.md, the review policy file, with generated paths and anything CI already enforces excluded.